**Our extraction schema has grown pretty big, and requests to Claude seem slower. Could the schema itself be responsible, or am I imagining things?**

The schema is a plausible cause. With JSON outputs, the structured outputs feature where you send a schema in `output_config.format`, the Claude API compiles that schema before Claude runs. For a large schema, the compile step can add latency to the request. It comes ahead of generation, so any delay it adds occurs before Claude starts on the answer.

Token counting is different in this respect. It works with structured outputs and counts tokens without compiling the schema.